**Counting preserved-thinking breaks on the Claude API**

On Claude models with preserved thinking, such as Claude Fable 5.1, Claude Fable 5.2 and Claude Haiku 5.5, the `signature` of every `thinking` block records the conversation that produced it: the system prompt, the tool set and all earlier messages. If a harness (the application code that assembles requests) later edits an earlier turn, the record no longer matches. In `drop_block` mode the API then drops the stale block and reports it in the response's `input_transformations` entries.

Tallying those entries request by request exaggerates the damage. A block that fails the check once fails again each time a later request replays it. Take a conversation of ten turns with a single edit at turn 3: eight responses carry entries, yet the harness broke the conversation only once. The meaningful measure is the number of *new* dropped blocks in each conversation.

Telling new from already seen requires a stable identity for each block. An entry's `path` does not provide one, because truncating or compacting the history moves blocks to different indexes, and a block counted at its old position would be counted a second time at its new one. The reliable method follows the `path` into the request body that was sent, finds the block there, and uses its `signature` as the key. A `redacted_thinking` block is keyed by its `data`.

With blocks deduplicated, two figures describe the harness. The share of conversations that have a first break is the baseline. The turn of that first break is the clue to compare with the code, since the request where a client-side digest of `system`, `tools` and `messages` changed is the one sent after the edit.